**Q: Mac user here. What do I have to install before Claude Code can sandbox its shell commands?**

Nothing. Claude Code's Bash sandboxing, the feature that limits where Claude's shell commands can write and which websites and servers they can reach, runs on macOS with no extra packages. The prerequisites depend on the operating system, so instructions that mention bubblewrap and socat are meant for Linux and WSL2, not for your Mac. On macOS you can go straight to turning it on. For a single project, type `/sandbox` in Claude Code, press Enter, and pick a sandbox mode on the **Mode** tab.